# Decision guide: which output limit to raise for Claude Code's Bash tool

Long output, such as a verbose build or a full test-suite log, may not reach Claude whole. Claude Code has one control for valid results and another for failures, so start by asking how the command ended.

| | Valid result | Failure |
| :- | :- | :- |
| Inline amount | Roughly 30,000 characters by default | Roughly 10,000 characters |
| Beyond that amount | A file path and a preview | A head-and-tail excerpt, with no file path |
| Control | `bashOutputMaxChars` setting | `BASH_MAX_OUTPUT_LENGTH` variable |
| Highest value | 128,000 | 150,000 |

**The command succeeded.** You may not need to change anything. The overflow is saved to a file in the session directory, truncated past 64 MiB, and Claude can read or search it after seeing the preview, which is up to 2,000 characters in a local session. To have more arrive directly, set `bashOutputMaxChars` to the number of characters Claude should receive inline:

```json
{
  "bashOutputMaxChars": 100000
}
```

**The command failed.** Claude has only the excerpt of about 10,000 characters and no file to consult. That excerpt is drawn from the first `BASH_MAX_OUTPUT_LENGTH` characters of the output, 30,000 by default. Raising the variable lets the excerpt come from further into the log. This option applies only outside cloud sessions.

**You are considering both.** When the two are set together, `bashOutputMaxChars` overrides `BASH_MAX_OUTPUT_LENGTH`.